**What information does Claude's Benevity connector return for a nonprofit?**

It returns a detailed profile. Through the Benevity connector, Claude draws on Benevity's database of verified nonprofits, and the profiles there include the organization's mission statement, descriptions of its programs, and its geographic focus. You also get a direct link to the organization's website. That link is useful when you decide to give, because the connector supports research only and donations are made on the nonprofit's own site. Anyone on a paid Claude plan (Pro, Max, Ultra, Team, or Enterprise) can use the connector to pull these profiles.